Oluwaseun wrote a launcher script for Claude Code in his team's dev container. Since he added a `--setting-sources` flag listing only `project`, the warning about running without permission checks has come back, although he accepted it long ago.

The flag is the cause. Accepting the `bypassPermissions` warning dialog records `skipDangerousModePermissionPrompt` as `true` in `~/.claude/settings.json`. If `--setting-sources` is passed without `user`, the dialog can appear again despite the earlier acceptance. Adding `user` skips it:

```bash
claude --permission-mode bypassPermissions --setting-sources user,project
```

With `user` in the list, his launcher starts without the dialog. `bypassPermissions` disables most permission prompts and safety checks, so the script should stay in isolated environments like containers, VMs, or dev containers without internet access.